No setting disables the **Feedback** option in the Claude Console, although each member decides whether to send anything through it. Ratings and comments submitted this way are known as Claude Console feedback. They fall outside CMEK (customer-managed encryption keys) on Claude Platform, so Anthropic's key encrypts them and the organization's key doesn't.